An engineer at a water utility had four errands for one project. He needed to look up pump suppliers online, get the text out of their product documents, find out who offers organized datasets, and read both programming documentation and published studies. He wondered whether a single addition to Claude could cover all of them.

The Firecrawl plugin in the Claude marketplace describes itself as doing each one. According to its listing, Firecrawl helps users search the web, extract page and document content, discover structured data providers, and research developer documentation and scientific papers. Supplier lookup falls under web search, the product documents under extraction, the datasets under discovering structured data providers, and the documentation and studies under research. He can get the plugin through the "Add to Claude" link on the Firecrawl listing.